"These empty braces do nothing, please delete them," reads a code review comment at a company that makes audio guides for walking tours. The reviewer is looking at a Go service that checks on a bulk Claude job writing tour scripts, and each call ends with a struct that has no fields set.

The braces have to stay. The service uses the Message Batches API on Claude Platform, which processes Messages API requests asynchronously. In the Go SDK, its methods that take a batch ID also take a params struct after the ID, even when that struct is empty. Each method has its own type: `Get`, which fetches the batch, takes `anthropic.MessageBatchGetParams{}`, and `ResultsStreaming`, which reads the results, takes `anthropic.MessageBatchResultsParams{}`.

```go
batch, err = client.Messages.Batches.Get(ctx, batch.ID, anthropic.MessageBatchGetParams{})
if err != nil {
    log.Fatal(err)
}

stream := client.Messages.Batches.ResultsStreaming(ctx, batch.ID, anthropic.MessageBatchResultsParams{})
defer stream.Close()
```